**Why changing one field means writing them all**

A developer reviewing a manufacturing plugin assumes that a step which adds one detail to a stored entry can send just that detail. She asks whether the other values would survive.

They would not. Under the quality register record contract in the claude-for-manufacturing plugin, an update rewrites the whole row. Rows are stored as `ArtifactData` documents, and the `set` operation replaces the document instead of merging into it.

The contract therefore sets an order of work for any skill that updates a row. The skill reads the existing row first, then carries forward every field it does not own when it writes. This matters because two skills share each row: `ncr-writeup` writes the fields from the NCR (nonconformance report), and `root-cause-capa` adds the investigation fields.